A property-management firm has just reactivated its maintenance-ticket agent and wants to clear any half-finished work from each conversation before reconnecting its tenant app.

Self-hosted Claude Managed Agents has a procedure for ending unfinished turns. An administrator applies it after unpausing, to every session of the agent that hasn't ended, including sessions of coordinators that use the agent as a subagent and aren't paused.

1. Send a `user.interrupt` event by itself.
2. Wait a few seconds, then read the session's status.
3. List its events with `order` set to `desc` (`Order` in C# and Go), which puts the newest first.

One interrupt may not settle a session. It closes open tool calls, but the agent can then answer an earlier message and call tools. The status and event check shows whether another round is needed.